**Besides demos, what does the Letta/Browserbase Opus 4.8 webinar cover?**

According to Anthropic's description, "Building Agents with Claude Opus 4.8: Live Demos with Letta and Browserbase" has the speakers explain what makes Claude Opus 4.8 uniquely capable for the use cases of Letta and Browserbase. The two teams also discuss lessons learned: what surprised them, what did not work at first, and the design decisions that unlocked the most value from the model. A Q&A rounds out the on-demand session, with two product builders and an Anthropic team member who, Anthropic says, work with Opus 4.8 every day. The builders are Charles Packer of Letta and Shrey Pandya of Browserbase, and Omeed Mariani represents Anthropic.